A developer of a meeting-notes tool keeps an inventory of each Claude API feature the product uses, with a line on what the feature stores. She is about to add request-to-request comparison to track down prompt cache misses and needs to fill in its row.

The feature is cache diagnostics, and its eligibility for zero data retention (ZDR) is "qualified". Restrictions apply to Covered Models. Under these terms, her prompts and Claude's outputs are not stored. What is retained, briefly, is a fingerprint made of cryptographic hashes and token-count estimates, which lets the API compare one request against the next.

Her application controls when that fingerprint is created. The API stores one only for requests that include the `diagnostics` object and stores nothing for those that omit it. A later request triggers the comparison by passing the earlier response's `id` as `diagnostics.previous_message_id`.